Fetching the feed twice and comparing the results is one developer's homemade check that Anthropic's staff-access history for a banking FAQ assistant has not changed. A colleague points out that both copies come from the same serving systems.

A stronger check exists for Access Transparency, the feature that records human views of covered content in the Compliance API Activity Feed. The organization's transparency log, which is in beta, is an append-only, signed record of its Access Transparency events. It comes with inclusion proofs and consistency proofs that the organization checks on its own infrastructure, independently of Anthropic's serving systems.

To confirm that the record has not been altered, the developer should verify that log. Its scope has a limit: events are committed to it only if they are recorded after the organization's log is created.